Connectors link Claude Cowork to messaging and project-management tools. With a messaging connector (Gmail, Slack), Claude drafts a reply inside the tool it would be sent from. With a task-tracker connector (Jira, Linear, Asana), Claude posts a decision, links the source, and marks the ticket done. A single prompt can request both. In Manual mode, Claude asks before sending or changing anything, unless the tool is set to Always allow.